The Enterprise Frontier Safeguards zero data retention (EFS ZDR) architecture for products built on Claude has automated safety systems write safety data to storage in the cloud account of the customer or of the company building the product, then read it for monitoring. The storage owner reviews Safety Cases, which are the potential risks that monitoring flags. Anthropic receives safety correspondence and monitoring metadata, and never inputs, outputs, or excerpts.